`ant apply` is a CLI command that syncs a Claude Managed Agents (beta) agent defined as a version-controlled file. It records the agent's ID in `claude-lock.json`.

```
ant apply
```

With the ID saved there, runtime code has no need to create an agent. Each run loads the ID and calls `sessions.create()` to start a session that references it.